Gareth, who builds firmware tooling on Linux, needs a leftover simulator process stopped, but Claude Code keeps declining the command with `pkill: refusing to run`. The short substring in the `pkill` pattern also matches the Claude Code process, and on Linux Claude Code refuses such a command in a Bash tool call.

He has two fixes. The first is to narrow the pattern so that it matches only the intended process, for example the full path of the target binary:

```bash
pkill -f /opt/tools/bin/simulator
```

The second applies when the current shell started the process. Adding `-P $$` limits the match to that shell's own child processes:

```bash
pkill -P $$ simulator
```

Gareth can tell Claude to use whichever fits how the simulator was launched.